A pipeline that produces technical manuals asks Claude for one chapter, waits for the stream to end, spends two minutes rendering diagrams, then requests the next chapter with the same product specification up front. Chapters take about 4 minutes to stream. The developer counted a two-minute gap and expected reuse, yet the specification keeps being processed again.

The clock starts earlier than he assumed. With prompt caching on Claude Platform, the lifetime of a cache entry is measured from the start of the request that writes or reads it, not from the end of its response. Generation time counts against it. Under the default 5-minute lifetime, a 4-minute stream leaves about 1 minute after completion for a follow-up request with the same cached prefix to start. He can send the next request before rendering the diagrams, or pay the additional cost for the 1-hour cache duration.